**My company pays for a Claude Team plan, so we should have the cloud browser, right? Nobody here can find it.**

Team plans don't include it. Claude's cloud browser, a browser hosted on Anthropic's servers that you can take over and hand back to Claude, isn't available on Free, Team, or Enterprise plans.

The plans that get it are Pro, Max, and Ultra, and it works on web, desktop, and mobile. It's also still in beta, with a gradual rollout, so someone on Pro, Max, or Ultra might not see it yet even though their plan is eligible.